**Q: To keep things fair, I was going to divide our pooled budget by headcount and make that each person's monthly limit in Claude Enterprise. That's how it's meant to work, right?**

That setup defeats the purpose. A pooled group budget, in beta for Claude Enterprise plan organizations, is one monthly amount that the whole group shares, and it isn't an equal share for each person. If you set the member monthly limit to the pooled budget divided by the number of members, you're back to one-person limits and lose the benefit of a shared budget.

Treat the member monthly limit as a guard rail against unusually high use by one person. A good starting point is about three times what the group's top spender spent last month.